**Q: Our online store has a few thousand help center articles. I figured I'd paste them all into the prompt so Claude can answer any customer question. Is there a downside?**

Yes. Sending every article with each question makes every request to the Claude API slow and expensive. The better pattern is to have your app search the help center and send Claude only the few articles that match, along with the customer's question. If someone asks "How do I return an order?", your app finds the articles about returns and passes just those. Retrieving the documents that match a question and having Claude answer from them is called retrieval-augmented generation, or RAG.